Working on the books of more than one company does not require a separate conversation with Claude for each. A user can switch from one company to another within a single conversation, according to the Claude marketplace listing for the plugin that provides QuickBooks Online bookkeeping in Claude. That plugin is named Intuit QuickBooks.